When a retrieval-augmented generation (RAG) pipeline needs precise keyword matching, embedding-based semantic search may miss the exact terms, so a lexical search is added next to it. Lexical search finds exact keyword matches through classic text search. A popular algorithm for this role is Best Match 25, abbreviated BM25, and it is the one that the Claude Academy course "Claude with Amazon Bedrock" combines with semantic search.